**Code review: reading a Claude response in Python without checking for a refusal**

The submitted code prints a reply from a Claude Messages API call made with the Python SDK:

```python
for block in response.content:
    if block.type == "text":
        print(block.text)
```

*Comment 1: the order of checks.* The Claude API runs safety classifiers, which are checks on requests and responses. If one declines, the result is a refusal, a normal response that stops before any output or somewhere in the middle. This loop prints nothing in the first case and a fragment in the second. Test `stop_reason` first. On a refusal, drop the partial output and display the explanation or a message written by the team.

*Comment 2: null safety.* Calling `print(response.stop_details.explanation)` directly is not enough. The details may be missing, and the explanation may be null. This version guards against both:

```python
if response.stop_reason == "refusal":
    details = response.stop_details
    explanation = details.explanation if details else None
    print(explanation or "This request was declined.")
else:
    for block in response.content:
        if block.type == "text":
            print(block.text)
```

*Comment 3: getting an answer anyway.* The revised code reports the refusal but doesn't retry. Since the project already uses the SDK, client-side fallback is a fit: a single setting on the client retries refused requests on another model. Note its two conditions before adopting it. It is a beta feature, and each retry goes out as an additional request.